**Shell, file and search tools for your own sandbox**

An agent whose tools run on your infrastructure needs code that executes its shell commands, reads and changes files, and searches them. For self-hosted Claude Managed Agents workers (beta), the SDKs supply that code as `bash`, `read`, `write`, `edit`, `glob` and `grep`. First create the execution context, an `AgentToolContext`. Then hand it to the toolset function for your language:

- Python: `beta_agent_toolset_20260401(env)`
- TypeScript: `betaAgentToolset20260401(ctx)`
- Go: `agenttoolset.BetaAgentToolset20260401(env)`